Oren is a backend engineer at a fintech company, not a member of the support team, though he belongs to the escalations channel. He notices that Claude assigned a failed-export complaint to the mobile team when it belongs to his own. He starts writing to the manager who set up triage, assuming that only she can change it.

He can fix it directly. With Claude Tag triaging an escalations channel, anyone in the channel can correct a severity or an owner, or change when Claude alerts a person.

Oren replies in the escalation's thread that exports belong to the data platform team, and Claude corrects the owner from that reply. If he wants the correction kept, he asks Claude to remember it for the channel, which uses Claude Tag's channel memory.